**Grouping the turns of a Claude chat in your traces**

A chat with five turns can mean five Anthropic SDK requests, each with its own OpenTelemetry span. Giving those requests one shared identifier, such as `conv_42`, links them into a conversation. Choose the identifier carefully: leaving prompts and responses out of spans with the `metadata_only` content mode does not hide it, because it is exported there just as in `content` mode. It must hold no personal data or secrets. The SDK records it as `gen_ai.conversation.id`, and you supply it through the `conversation_id` option.